Foundation, pilots, and scale are the three parts of an approach that Anthropic recommends to retail leaders adopting AI. In Anthropic's words, a retailer should "lay your foundation with stakeholder alignment and governance, launch strategic pilots designed for quick, impactful wins, and scale what works while building organizational capability." This three-part approach is set out in The Enterprise AI Transformation Guide for Retail.